To get a Claude Managed Agents session moving again after it halts on spending, raise its dollar cap. That cap is the session budget, and the halt is identified by `stop_reason: budget_reached`. When sessions come from a deployment, every session the deployment starts is given the same budget, and each budget limits the list cost of its own single session.